**My weekly summary prints "Anthropic never viewed our data" whenever the event count is zero. Is that wording accurate?**

It claims more than the result supports. A Compliance API Activity Feed with no `anthropic_access` events shows no access by Anthropic personnel for the data that Access Transparency covers, and that coverage doesn't extend to every piece of data in your organization.

Timing matters too. An event can arrive up to 2 business days after the access it records, so the last couple of days may be incomplete when the summary runs.

On Claude Platform there's a further gap: data in customer-owned storage currently has no Access Transparency record, so a zero count says nothing about it. Closer wording would be "no recorded access so far, for data that Access Transparency covers."